**Q: Is it true that I can now use an Adobe or Atlassian app from inside Claude?**

Yes. That is what Claude's upgraded interactive connectors are for. Anthropic announced, in "More ways to work with Claude: Sheets, Whiteboards, and Interactive Connectors," that partners can embed their apps directly in Claude. A user can then work in Adobe, Atlassian and other partner apps without switching tabs. Anthropic describes interactive connectors as a step beyond its regular connectors, which are how Claude reaches context spread across a team's emails, apps and drives. The interactive kind puts the partner's app itself in Claude.